`claude-sonnet-5` is the Claude API model ID for Claude Sonnet 5, which Anthropic released on June 30, 2026 as the next generation of its Sonnet model family. The launch price was $2 / $10 USD per MTok (million tokens) and was announced as introductory. That label stopped applying on August 10, 2026, when the same $2 / $10 figures were made the model's standard price.